Late in a long session, a tabletop-game narrator app rewrites its system prompt to reflect a new chapter and tweaks its dice tool's definition. The next request, which includes Claude's earlier thinking blocks, fails with a 400 error.

This can happen in the Claude API on models with preserved thinking. Editing the tools, the system prompt or an earlier message invalidates the thinking blocks that come after the edit. Modifying a tool definition is such an edit, and so is adding the web search tool. A request that sends the invalidated blocks back can get a 400 error.

The way to avoid the error is to change tools or instructions by appending a message instead of editing what came before. The narrator leaves its original system prompt and history intact and delivers the new chapter's instructions in an appended message.